JSON Schema 2020-12 figures in two finalized Model Context Protocol (MCP) proposals: its role as the default dialect is SEP-1613, created 2025-10-06, and conformance of a tool's `inputSchema` and `outputSchema` is SEP-2106, created 2026-01-06. The format of tool names is set out in SEP-986 (2025-07-16). Extra metadata for implementations, resources, tools and prompts is in SEP-973 (2025-07-15), and separating request payloads from the RPC methods definition is SEP-1319 (2025-08-08). All five Specification Enhancement Proposals (SEPs) are Standards Track with status Final.